# Worked example: one sentence through `/brand-review`

This hypothetical case shows which checks of the `brand-review` skill apply to a short draft. The skill belongs to the Marketing plugin in Anthropic's `anthropics/knowledge-work-plugins` repository, and it starts when a user runs `/brand-review` or asks to review, check or audit content against brand guidelines.

Suppose a configured style guide requires the Oxford comma, writes the product name as "TaskBoard", and lists "synergy" as a term to avoid. The user runs:

```
/brand-review Taskboard is the fastest way to plan, track and hit your OKRs with real synergy.
```

**Terminology and Language.** This check looks at the capitalization and formatting of product names, feature names and branded terms, so "Taskboard" is a deviation from "TaskBoard". It also searches for "avoid" terms, which covers "synergy". Correct use of preferred terms and a jargon level suited to the target audience fall under the same check.

**Style Guide Compliance.** Grammar and punctuation follow the guide, so "plan, track and hit" lacks its Oxford comma. "OKRs" is an acronym that is not defined on first use. In a longer piece, this check would extend to title case versus sentence case, conventions for headers, lists and emphasis, and number and date formats.

**Legal flags.** "Fastest" is a superlative with no evidence or qualification, which is the skill's definition of an unsubstantiated claim ("best" and "only" are its other examples). Two neighboring flags have nothing to catch here. Missing disclaimers concern financial claims, health claims or guarantees that may need them, and comparative claims are competitor comparisons that could be challenged.